A chart generated by Claude's code execution tool can be downloaded, and so can a file that a skill creates. A PDF that the developer uploaded cannot be fetched back that way. The Claude Files API reports this distinction in the file object's `downloadable` field, which developer uploads carry with the value `false`.